In "Zero Trust for AI agents," Anthropic says that frontier AI tools speed up both sides of security work. Defenders who adopt the tools find and fix bugs faster. Attackers move faster too, the guide says, and it names two routes: they can adopt the same tools, or they can simply wait for defenders' patches and reverse-engineer those patches into exploits.